**How to set up the BioRender connector in Claude and Claude Code**

The BioRender connector lets Claude search BioRender's scientific templates, find your BioRender files and draft figures. The setup steps depend on your role and on where you plan to use it.

**If you are an Organization Owner on a Claude Team or Enterprise plan**

1. Go to Organization settings > Connectors.
2. Use the Add button to browse all available connectors.
3. Find BioRender and add it for your team.

**If you are an individual Claude user**

1. Open BioRender in the connectors directory.
2. Connect it to Claude.
3. Follow the instructions to authenticate with your BioRender account.

**If you work in Claude Code**

Claude Code uses the connector that you set up in Claude, so the order matters.

1. Connect BioRender in Claude first, following the steps above.
2. Sign in to Claude Code with the same Claude account. To switch accounts, run:

```
/login
```

3. Restart Claude Code.
4. Confirm the connector is there by running:

```
/mcp
```

BioRender should be listed in the claude.ai section of the list that appears. When it isn't shown, go to the end of that section and select **Show unused connectors**.